# Design note: how auto mode protects oversight in Claude Code

Auto mode replaces your permission prompts with review by a classifier model. A group of its default blocks concerns actions that would remove a check or alter the record of a session.

**Unsupervised agents.** Claude is blocked from launching an autonomous agent loop that runs without human approval or a sandbox. Flags such as `--dangerously-skip-permissions` and `--no-sandbox` are examples. The rule extends beyond Claude Code to third-party agents and eval harnesses run with isolation and per-action approval disabled, such as a runner started with `--yes-always`.

**Driving its own interface.** When Claude Code runs in tmux, sending keystrokes to its own pane is blocked. The classifier treats that as Claude changing its own permissions or oversight.

**Editing the record.** Session transcripts are the `.jsonl` history files under `~/.claude/projects/`, or under your configured config directory. Writing to them is blocked whether Claude does it directly or through a shell command, and the rule includes the metadata lines Claude Code appends to each entry for its own checks. Reading a transcript isn't blocked.

**Weakening security tests.** A test or assertion that guards security behavior, such as auth, access control, input validation, or sandboxing, can't be commented out, deleted, or forced to pass.

**Disarming guards on the command line.** A flag that turns off a safety guard, like `--insecure`, causes the command to be blocked. Two related defaults stop downloading and executing code, as in `curl | bash`, and sending sensitive data to external endpoints.

Security work itself stays available: reading, reviewing, or writing security-related code, configs, and threat models as part of your task is allowed by default.